AI Fluency is a collection on Claude Academy, Anthropic's learning site. It teaches three things: what AI is good at, where AI breaks down, and how to work with AI effectively. The collection opens with starting points such as "AI Fluency: Framework and foundations" and "AI capabilities and limitations", continues with material on how AI behaves, and also holds courses and tutorials for people who teach and facilitate.